**Q: Once my MCP client is connected, what do the two sides actually say to each other? Which messages should I learn first?**

After connecting, the client and server exchange specific message types defined in the Model Context Protocol (MCP) specification. Two request/result pairs are the main ones you'll work with:

- `ListToolsRequest` / `ListToolsResult`: the MCP client asks the MCP server which tools it provides and receives the complete list.
- `CallToolRequest` / `CallToolResult`: the MCP client tells the MCP server to run a specific tool with given arguments and receives the execution results.

In both pairs the client sends the request and the server sends back the result. The first pair covers finding out what is available, and the second covers running it.